A computer use agent running on Amazon Bedrock with Claude Sonnet 5.5 may rely on the `computer_20251124` tool. Pointing that agent at Claude Sonnet 5.6 results in a 400 error, because the newer model doesn't take that tool. The developer has to revise the agent loop and adopt the toolset that Claude Sonnet 5.6 requires for computer use, named `computer_toolset_20260801`.